**Q: Ordering question. If I send a `system.message` along with a tool result, does the agent always see the script's output first?**

Not always. In a Claude Managed Agents session with async tools, which is in beta under the header `managed-agents-2026-04-01`, a `system.message` that you send with a call's result can take effect before the agent reads the script's output.

This matters for how you word the system message. Suppose the agent's script called your custom deploy tool, and you return the result along with a `system.message`. The message can already be in force at a point when the agent hasn't read what the script produced. Write it so that it makes sense without that output, and avoid wording that assumes the agent has seen it.